**Decision Guide: Is This a Job for the Board-Minutes Skill?**

The board-minutes skill belongs to the corporate-legal plugin in Anthropic's GitHub repository anthropics/claude-for-legal. It drafts minutes in house format, meaning the structure and resolution language learned from a company's own seed minutes. The cases below show where its role ends and who or what takes over.

**The board is acting by written consent in lieu of a meeting.** Use the separate command `/corporate-legal:written-consent`. The board-minutes skill sends this drafting there, and that skill takes care of precedent search, state-law confirmation and the scope warning for major one-off actions.

**You want the discussion captured as it happens.** The skill cannot supply this. It is not present at the meeting and records nothing in real time. Its inputs are the meeting materials and what the attorney provides.

**You need to know whether a resolution is legally valid or sufficient.** That question goes to the attorney. The skill writes resolutions in house format and makes no determination about their adequacy, which it describes as "the attorney's call."

**You want finished minutes.** The skill produces a draft only. It does not finalize minutes, and the draft has to be reviewed by an attorney before circulation.

**You want the minutes sent out.** The skill does not distribute them. Reviewing, editing and circulating belong to the attorney, using their own process.

**You have an agenda or slides from a board or committee meeting and want a draft to review.** This is the task the skill was written for.